Owen manages a logistics company's head office and wants to print a scannable code for every bookable desk, along with an inventory of workspace assets held in Zoom. His developer finds neither call under the basic `workspace:read` permission.

Both are under `workspace:read:admin`, the classic OAuth scope for viewing workspace reservation information for the account. A scope is a named permission a Zoom app requests. The reference in the partner-built Zoom plugin for Claude lists 14 APIs for it, and eight do not appear under `workspace:read`: Get a user's workspace's reservations, Get Workspace Calendar Free/Busy Event, Get a workspace, Get a workspace QR code, Get a workspace asset, Get all workspace assets, List released workspaces by timeout, and List workspace reservation questionnaires.

The developer requests `workspace:read:admin`, then uses Get a workspace QR code and Get all workspace assets.